A logistics company keeps its shipment-tracking MCP server on an internal host and wants Claude Enterprise users to reach it. The engineer has an MCP tunnel stack on Docker Compose and drafts an entry named `Shipment_API` pointing at `http://track.example.corp/mcp`.

That entry is a route, the mapping from a name to an internal server, and the tunnel stack needs at least one. The draft breaks the rules for both halves. A route name uses only lowercase letters, digits, and hyphens. The internal URL takes the form `scheme://host:port` and carries no path. A valid version in `config/mcp-proxy.yaml` looks like this:

```yaml
routes:
  shipment-api: http://track.example.corp:8080
```

If the team switches the address to `https://`, the proxy settings also need `include_system_cas` or a mounted `ca_file`.